Ten thousand product descriptions for a hardware-store catalog went to the Claude API as one batch. The import script counted zero failures and published the lot, and then shoppers found items with no text at all.

The script trusted the result type, which does not reveal refusals. When Claude declines a request in a batch, that result still has the type `succeeded`. A batch can therefore report no errors while some of its results hold no answer.

The catalog team needs one more check in the import step. For each result of type `succeeded`, it reads `stop_reason` and sets aside those where the value is `refusal`. The refused requests are then collected and resent, and only results that pass the check get published.